A fallback model can run and still decline. With server-side fallback (beta) on the Claude API, where refused requests pass to further models, a successful chain and an exhausted chain look alike in `usage.iterations`: `message` entries for models that declined, ending in `fallback_message`. In the successful case, each declining model leaves one `fallback` block in `content`. In the exhausted case, each handover between models leaves one. The field that identifies a turn in which all models declined is `stop_reason`, with the value `refusal`.